# Decision guide: is your connector eligible for Continue with Claude?

Signing in with Claude, a beta feature, lets new users sign up for your application while adding your connector in Claude. Answer these questions before you write any code. Each one needs a yes.

**Is the connector remote, and does it always require authentication?** Its listing must have **Authentication requirement** set to **Always required**.

**Does it connect without a form in Claude first?** A region picker or a field for a server URL, shown in Claude before the connector connects, rules the connector out.

**Is the listing Verified?** A Community listing doesn't qualify. The Verified listing must also be published, and it must have one server address.

**Do you hold the Admin role in a Claude Console organization?** That role is required, along with a homepage on a domain that you can prove you control.

**Do you control your authorization endpoint and login page?** A vendor can host them, but you still need control of both.

**Does your product have a permission screen?** This is the page where a person allows an OAuth client, such as Claude, to access their account with you.

**If your OAuth app is a confidential client, can your authorization server authenticate as that app?** Examples include a client secret or client assertions from AWS, Google Cloud or Kubernetes. You must also set up the app's client authentication so that it accepts your authorization server too.

A team with a published Community listing and an optional authentication setting, for example, fails two of these checks. It needs a Verified listing and the **Always required** setting.